**The campaign is off, but drafts may keep coming**

An ad agency's client cancels a product launch while an agent is generating copy for forty regions. The account manager needs the background work ended, and the developer reaches for an interrupt.

That is the wrong event in Claude Managed Agents (beta). A `user.interrupt`, sent without `session_thread_id` or with the primary thread's ID, stops the agent's current turn and ends no workflow run, the server-side execution of the agent's multi-agent program. Runs are stopped by asking the agent in a `user.message`. With the Python SDK:

```python
client.beta.sessions.events.send(
    session_id,
    events=[
        {
            "type": "user.message",
            "content": [{"type": "text", "text": "Stop all of your runs."}],
        },
    ],
)
```

A run stopped this way ends with the `result` `{"type": "stopped"}`. The message returns 400 while the session is `idle` with `budget_reached`, or with `requires_action` (a session with async tools can accept it then).